**Q: I looked on the Zoom Video SDK video helper for HD and mirror options and came up empty. Where do settings like that live, along with echo cancellation and a mic test?**

They sit on separate settings helpers. The Zoom plugin's Windows Video SDK guide (`anthropics/knowledge-work-plugins`) lists four at Level 1 under the root `IZoomVideoSDK`, for configuring devices and behavior:

- `getVideoSettingHelper()` has `enableHDVideo()`, `enableMirrorEffect()` and `setVideoQualityPreference()`.
- `getAudioSettingHelper()` has `enableAutoAdjustMicVolume()`, `enableStereoAudio()` and `setEchoCancellationLevel()`.
- `GetAudioDeviceTestHelper()`, with a capital G, returns `IZoomVideoSDKTestAudioDeviceHelper*`, which has `startMicTest()`/`stopMicTest()`, `startSpeakerTest()`/`stopSpeakerTest()` and `playMicTest()`.
- `getShareSettingHelper()` has `enableGreenBorderWhenSharing()` and `setShareScreenSetting()`.